Retrying requests, handling errors and streaming responses are common needs for code that calls the Claude API. Built-in support for all three comes with Anthropic's client SDKs. Many popular languages are covered, so a Java, C# or TypeScript team has an SDK available, as do teams using Python, Go, PHP or Ruby. Rust developers have one as well, currently labeled beta.